**Q: We run a platform with many tenants and want to serve a Claude Agent SDK agent to all of them. When is it worth running our own cluster instead of a single VM or a serverless host?**

Your case is one of the three that justify it. The Claude Cookbook's guide to hosting a Python Claude Agent SDK agent (May 22, 2026) puts Kubernetes on your own cluster at tier 3 and picks it for multi-tenant deployments, regulated environments and full control. By comparison, tier 1 (Docker on a machine or single VM) suits single-tenant use, and tier 2 (Modal, managed serverless) suits teams that would rather not manage infrastructure. On Kubernetes, the cluster works with a small gateway in front, and the agent container is the same image as in the other tiers.